The last task for a developer at a recipe-kit company is getting the ingredient-sourcing server to appear in claude.ai. Its route on the Claude Enterprise MCP (Model Context Protocol) tunnel is live, and its OAuth authorization server is outside the network and doesn't block Anthropic, so the standard steps apply.

An Owner or Primary Owner adds the custom connector. The developer hands over the connector URL, the authentication settings to choose, and any OAuth client ID. The Owner then does the following:

1. Go to **Organization settings > Connectors** and click **Add** or **Add connector**.
2. Select the custom connector option, and select **Web** if the dialog asks for a type.
3. Enter the URL, check or enter the name, and choose the authentication settings.
4. Leave **Tunnel OAuth configuration** off and click **Add**.

Testing the tunnel with a tool call then confirms that the route works.